Sensitivity label blocking in the Microsoft 365 connector for Claude (Enterprise plans) leaves some content neither checked nor blocked. That includes file types other than Office, PDF, and MP4, such as text files, images, and archives; image and text attachments on email that isn't blocked; calendar events; Teams messages; meeting transcripts; SharePoint pages and lists; files inside a folder that Claude moves, copies, or deletes; quoted text in replies; and content Claude creates.